When Claude Desktop can't start a session and a managed proxy or timing setting has stopped working, a user may have named a server to run sessions in the editable local configuration. The app rejects that server, and most app-behavior keys lapse, among them proxy keys and update, restart and re-check timing; `releaseChannel`, `disableAutoUpdates` and `updateViaUpdatesHost` survive. This can happen when the MDM profile holds only app-behavior keys and no connection. There are two safeguards: put the connection in the profile, or, for devices that only use claude.ai sign-in, set `deploymentMode` to `1p`.